**My orchestration refresher is 400 words long. Should it restate all the rules?**

*I figured a reminder to Claude ought to repeat everything, in case earlier instructions have faded.*

Trim it. In Anthropic's orchestration mode example for the Claude API, the reminders (mid-conversation system messages that switch default subagent fan-out on and off) are brief by design. They do two jobs: flip the mode, and point to the description of the Workflow tool, the tool that launches subagents. The heavyweight instructions live in that description. The Python example's whole refresher is one line:

```python
MODE_REFRESH = "Orchestration mode is still on. Use the Workflow tool; see its standing consent section."
```

Move your detailed rules into the tool description and let the refresher refer to them.